**How `/config` sets and clears `minimumVersion` in Claude Code**

`/config` in Claude Code can pin a minimum version for you. Change **Auto-update channel** to stable, then choose the option to stay on your current version. Claude Code records the version you're running as `minimumVersion`, the floor below which updates won't install, so a native installation avoids a downgrade. The pin is removed if you later return to latest through `/config`, because Claude Code clears the minimum at that point.